A public library's cataloging assistant merges duplicate book records. When a librarian halts a merge, the tool returns the single word "cancelled," which leaves out which merge it was and what had been done.

The merge runs as an async tool call on the Claude API, a call that stays `running` until a later result ends it. To cut it short, the app writes a `failed` result whose `content` has three parts in this order: whatever identifies the work, such as the job ID; any output not yet sent to Claude; and a fixed closing text.

```json
{
  "type": "tool_result",
  "tool_use_id": "toolu_01",
  "content": "Job 31: merged records 200 to 260. This tool call was stopped before it finished. Its outcome is unknown.",
  "status": "failed"
}
```

This result informs Claude only. The app stops the merge in its own code.